# Deciding whether to use Outcomes in Claude Managed Agents

Outcomes attaches a checking agent, the grader, to a Managed Agents session. You describe in a rubric what finished work looks like and how to verify it, and the platform runs the grader in a separate context window. These questions help you judge the fit.

**Are you reviewing and re-prompting by hand?** If your routine is to read what the agent produced, find the faults and send another prompt, Outcomes automates that routine.

**Do the faults hide behind a polished surface?** Outcomes is aimed at work that appears complete but isn't. In a research brief, typical cases are a thinly treated topic, a quote that no longer matches its source, and a footnote to a press release in place of the original filing.

**Could you write your feedback in advance?** Most comments made in manual review rounds could be written before the agent starts, and those comments are the raw material for a rubric.

**What if you have no rubric?** Give Claude an example of the artifact that you know is good, ask it to analyze what makes it good, and convert the analysis into criteria. This reliably works better than drafting criteria from a blank page.

**Can you build on a beta?** The `user.define_outcome` event and the `span.outcome_evaluation_*` events are in the Managed Agents beta. In Python, the Claude Cookbook Outcomes guide (May 3, 2026) declares:

```python
BETAS = ["managed-agents-2026-04-01"]
```

It then supplies `betas=BETAS` when calling `client.beta.agents.create` and `client.beta.sessions.create`.